Orders reach Priya's warehouse in different shapes. For most parcels she is happy to let the system pick the courier. For a few fragile items she wants the choice in her team's hands, and after a weekend sale she has a large pile to send through together. She asks whether Claude can help with all of these patterns on Voila.

The Voila API plugin, listed in the Claude plugin marketplace, supports three shipping workflows: Smart Shipping, Manual Selection and Bulk Asynchronous processing. Smart Shipping means automatic courier selection, which suits her everyday parcels. Manual Selection is the workflow to ask about for the fragile items, and Bulk Asynchronous processing is the one to ask about for the post-sale pile. With the plugin installed, she can begin with a prompt that its listing suggests: "Create a shipment using Smart Shipping to a UK address".